Page budget enforcement in the S&P Global tear-sheet skill (anthropics/financial-services) controls what happens when a generated Word tear sheet runs longer than its target. Each audience's reference file specifies a default page length and a numbered cut order. If the rendered document exceeds the target, Claude is instructed to apply cuts in that order as a strict priority stack, removing section 1 completely before touching section 2. Shrinking font sizes or margins below the template minimums is not allowed.